When a team plans an agent that fills in web forms or clicks through a desktop application using Anthropic's Python or TypeScript toolset classes, the choice of API is already settled. The Messages API supports those classes in beta on select models, while Managed Agents lists them as not available. This restriction applies to both the browser use SDK toolset and the computer use SDK toolset, so neither one can be used in Managed Agents.